**Getting rid of it for good**

The conference that Abdul organized has wrapped up, and he wants the daily agenda tile that Claude made for his iPhone gone entirely, not just out of sight.

For Home Screen widgets made with Claude for iOS (beta on the Pro, Max, and Ultra plans), deletion happens in the Claude app:

1. Open the widget in Artifacts.
2. Tap the three-dot menu "···."
3. Tap "Delete."

Abdul should read the alert before confirming. If it names a scheduled task, that task and its past runs are deleted along with the widget, and chats from those runs can be deleted too. Anything he entered in the widget is also lost. If the agenda comes from a task in a project or one he made himself, deleting the widget doesn't stop it, so he should delete that task under Scheduled.